A pause on a self-hosted Claude Managed Agents server alters session responses. Sessions that haven't ended stop reporting a string in `status` (spelled `Status` in C# and Go) and report an object resembling the agent's status. Five SDKs can raise an error on reading it: C#, Java, PHP, Ruby and Rust. To inspect the sessions without that risk, use this Python loop, where `agent` is the retrieved agent:

```python
for session in client.beta.sessions.list(agent_id=agent.id, include_archived=True):
    print(session.id, session.environment_id, session.status)
```

Non-administrators don't see every session in the output.